Stopping a tool call in Claude Code before it runs requires a command that knows what is about to happen and has a way to refuse. Claude Code supplies the first part by sending the tool name and input to the command's stdin as JSON. The second part is the command's exit code, which governs the outcome, with 2 meaning block. A command wired up this way is a hook on the PreToolUse event.